A build engineer's pipeline asks Claude Code for schema-shaped data and hands it straight to the next step. It worked for weeks, then one night the next step failed because the data it expected wasn't in the response.

With `claude -p --output-format json --json-schema`, Claude Code places the schema-conforming data in the `structured_output` field. If a run ends without valid structured output, for example because Claude declined the request, the response has no `structured_output` field. A script should check that the field is present before using it:

```bash
out=$(claude -p "Extract function names from auth.py" \
  --output-format json \
  --json-schema '{"type":"object","properties":{"functions":{"type":"array","items":{"type":"string"}}},"required":["functions"]}')

if [ "$(printf '%s' "$out" | jq 'has("structured_output")')" = "true" ]; then
  printf '%s' "$out" | jq '.structured_output'
else
  echo "no structured output" >&2
fi
```